Real estate counsel at a retailer is reviewing how his list of questions was turned into spreadsheet columns. He wants to understand each piece before approving it.

In a schema for the tabular-review skill (corporate-legal plugin, Anthropic's claude-for-legal repository), every column has a stable `id`, a human `label`, a `type` that constrains the answer format, and a `prompt`, which is the question a reviewer reading the document would ask. Columns of type `classify`, which return one value from a fixed list, also have an `options` list. The skill's example schema includes this date column:

```yaml
- id: effective_date
  label: "Effective Date"
  type: date
  prompt: "When did the agreement become effective?"
```

Because its type is `date` rather than `classify`, it carries no `options`. He can check each of his columns for the same parts.